# Design note: native Windows or WSL for Claude Code

**Question.** A team on Windows laptops has to decide where Claude Code will run. The options are native Windows, WSL 2 and WSL 1, where WSL is the Linux environment on Windows. The choice depends on where the projects are located and which features are needed.

**Native Windows.** This fits Windows-native projects and tools and has no required prerequisite. Git for Windows is optional but recommended, since it allows Claude Code to use the Bash tool. On a machine without it, PowerShell serves as the shell tool. Sandboxing, meaning sandboxed command execution, is not supported.

**WSL 2.** With WSL 2 enabled, this option suits Linux toolchains, and it is the only one of the three that supports sandboxing.

**WSL 1.** This is the fallback for machines where WSL 2 is unavailable. It needs WSL 1 enabled and has no sandboxing support.

**Decision.** The team builds with a Linux toolchain and wants sandboxed commands, so it picks WSL 2.

**Consequences.**

- Git for Windows is not needed for a WSL setup.
- Installation uses the native command shared with macOS and Linux, run in the WSL terminal:

```bash
curl -fsSL https://claude.ai/install.sh | bash
```

- Git itself remains optional, but developers who upload a local repository to a cloud session from WSL need git 2.31 or later. The `claude plugin eval` command has the same minimum whenever git is installed. Each developer can check with `git --version`.